While testing a Mac app for running town council sessions, Oluwaseun notices that the buttons meant for the person leading the meeting become active the moment the window opens. He asks the team when they ought to switch on.

The Zoom plugin in Anthropic's knowledge-work-plugins repository settles this in its macOS Meeting SDK start pattern, the flow for a host. Its third step reads: "Host-only controls enabled after privilege verification." Two steps come before it. The backend provides the host's `ZAK` token and a role-aware signature, and the start flow executes with the host token. Enabling the controls is a separate, later step that waits on a check of the user's privileges. The team changes the app so that the host-only controls stay disabled at first and are enabled once that verification is done.